Three different fractions of the base input price can apply to cached input on Claude, and the model decides which. The smallest, 2.5%, belongs to Claude Fable 5.1 and Claude Fable 5.2. The middle rate of 5% covers Claude Sonnet 5.5, Claude Sonnet 5.6, Claude Opus 5.5 and Claude Opus 5.6. Any model outside those six uses 10%. A budget spreadsheet spanning several models needs a per-model column for this charge, which is the prompt cache read price.